One shared, cancellable context keeps a Claude Managed Agents event loop and the Go SDK's custom tool execution on the same lifetime. Derive it first, start your own loop in a goroutine that cancels the context on exit, and hand that context to the session tool runner last. The loop, named `followSession` below, is application code adapted from the ordinary streaming loop and is not an SDK function. The shared value is `runCtx`, produced by `context.WithCancel`.

```go
runCtx, stop := context.WithCancel(ctx)
go func() { defer stop(); followSession(runCtx) }()

runner := client.Beta.Sessions.Events.NewToolRunner(runCtx, session.ID, anthropic.SessionToolRunnerOptions{
    Tools: []anthropic.BetaTool{runTests},
})
```